**Where `search_result` blocks may appear**

The `search_result` content block, which gives Claude citable text with a source and title, is restricted by message role in the Claude Messages API. It is valid only in user messages, either at the top level of the content or nested in a `tool_result`, which is itself part of a user message. An assistant message that contains a search result is rejected. Managed Agents is narrower still and accepts the block only in tool results, such as a `user.custom_tool_result` event.